# Decision guide: do you need Anthropic Support to set your Claude billing address?

Start from the target. The billing address on a Claude account should be the primary place of business that receives the product. Compare that location with the address on your payment method.

**The two addresses are the same.** No special request is needed.

**They differ, and you need the account to show the business location.** Contact Anthropic's Support team. Support requires documentation verifying your primary business location, and the accepted documents depend on whether you are a US customer.

| Customer | Documentation that verifies the primary business location |
|---|---|
| Non-US | VAT registration certificate matching the requested location |
| US | State of incorporation, business license, or tax ID documentation |

Gather the right item before you write to Support. A customer outside the US should confirm that the VAT registration certificate corresponds to the location named in the request, since a match is part of the requirement. A customer in the US chooses among three kinds of evidence, and a VAT certificate is not one of them.

**Direct editing on some accounts.** Sales-assisted Team plans and Enterprise plans can update the billing address directly in Settings > Billing > Billing Addresses, where changes take effect immediately for future invoices. Paid API contracts update it directly in the Claude Console under Settings > Billing > Billing Addresses. On Pro, Max, self-serve Team and self-serve API accounts (usage tiers 1-4), the address comes from the payment method.